**Questions and answers: talking to a running Claude Managed Agents session**

Claude Managed Agents is a beta feature of Claude Platform. Its endpoints need the `anthropic-beta: managed-agents-2026-04-01` header, which the SDKs set on `client.beta.sessions.*` calls.

*What does the smallest message to a session look like?*
The SendEvents request body is an object with one key, `events`, holding an array. A single user message still goes inside that array:

```json
{"events": [{"type": "user.message", "content": [{"type": "text", "text": "Hello"}]}]}
```

*Can I add system-level instructions after the session has started?*
Yes, on models that support it. A `system.message` event appends system-level context, and that context applies to the current turn and to the turns after it. The event travels in the same `events` array as a user message, with `type` set to `"system.message"`.

*Which models accept `system.message`?*
Claude Fable 5.2, 5.1 and 5; Claude Mythos 5.2, 5.1 and 5; Claude Opus 4.8 and later; Claude Sonnet 5.5 and later; and Claude Haiku 5.5. Claude Sonnet 5 does not support it. The check looks at the agent's primary model and at no other model.

*My application ran a custom tool. Does its output go back as a user message?*
No, tool output has a dedicated event type, `user.custom_tool_result`. It has three fields besides `type`: `custom_tool_use_id`, a `content` array, and the boolean `is_error`.

```json
{
  "type": "user.custom_tool_result",
  "custom_tool_use_id": "sevt_abc123",
  "content": [{ "type": "text", "text": "Result data" }],
  "is_error": false
}
```

*Which SDK method sends these events?*
In Python and TypeScript it is `client.beta.sessions.events.send`, and in Go it is `client.Beta.Sessions.Events.Send`.